# Looking Up One Model with the Claude Models API (Beta)

The beta version of the Claude API includes an endpoint called Get a Model. It is reached with `GET /v1/models/{model_id}` and returns information about a single model.

The path has one parameter, `model_id`, which is a string. It takes either of two kinds of value: a model identifier, or a model alias, which is an alternative name that stands for a model. Because both are accepted, the endpoint serves two purposes. A developer who already holds a model ID can use it to learn about that model. A developer who holds only an alias can use it to resolve that alias to a model ID.

A successful call returns a `BetaModelInfo` object. The example 200 response for the endpoint contains twelve top-level fields: `id`, `allowed_fallback_models`, `capabilities`, `created_at`, `deprecated_at`, `display_name`, `lifecycle`, `line`, `max_input_tokens`, `max_tokens`, `retires_at` and `type`. The `type` field holds the value `"model"`.

The model in that example is Claude Opus 5.5. The excerpt below keeps only the fields that name and classify it:

```json
{
  "id": "claude-opus-5-5",
  "display_name": "Claude Opus 5.5",
  "lifecycle": "active",
  "line": "opus",
  "type": "model"
}
```

Here `id` carries the identifier `claude-opus-5-5`, while `display_name` carries the readable name "Claude Opus 5.5". The `line` value is `opus` and the `lifecycle` value is `active`.